**When nothing has happened: reading an MCP poll result**

Most polls for MCP events find no activity, and a server should be able to answer those cheaply. It signals the quiet case with an empty `events` array. When events do exist, each one arrives with an `eventId`, `name`, `timestamp` and `data`, while the cursor sits once at the response level rather than on each event. This is the result of `events/poll` under SEP-3415 (MCP Events extension, Final, created 2026-10-05), which also includes `resultType`, `truncated`, `hasMore` and `nextPollMs`.

```json
{
  "resultType": "complete",
  "events": [],
  "cursor": "historyId_99842",
  "truncated": false,
  "hasMore": false,
  "nextPollMs": 30000
}
```